**Cleanup PR removed a `url_policy=None` argument. Harmless?** *It looked like a redundant default in our Python browser agent, so I deleted it.*

That deletion reversed the behavior. In the beta browser toolset of Anthropic's Python and TypeScript SDKs, the URL policy is the function that vets the URL in each `navigate` call Claude makes, and "null" differs from "absent":

- With `url_policy=None` in Python or `urlPolicy: null` in TypeScript, the SDK refuses every `navigate` to a URL.
- With the option left out, the SDK checks no URL, and the Claude API doesn't filter the URLs Claude opens. In TypeScript, `undefined` counts as left out.

Your agent went from navigating to no URL at all to navigating unchecked. Restore the argument, or pass a real policy that refuses every URL the task doesn't need.